**`keep-coding-instructions: true` in my Claude Code output style seems to do nothing. Why?**

Your session may be using the shorter system prompt. Claude Code gives Claude one of two system prompts, a full one or a shorter one, and which you get depends on the model. The `keep-coding-instructions` frontmatter field tells Claude Code to retain its section of built-in software engineering instructions next to your custom output style. The shorter prompt doesn't contain that section in the first place, so the field changes nothing there.

If you need to depend on the field, set `CLAUDE_CODE_SIMPLE_SYSTEM_PROMPT` to `0`. That value selects the full system prompt whatever the model. Under the full prompt, a custom style drops the software engineering section unless `keep-coding-instructions` is `true`.